**`default`, `slack_default` and the reply mode options**

`default` and `slack_default` are settings levels (places a value can come from) under both `items.sources.enabled` and `items.sources.environment_id` in the Anthropic Terraform provider's `anthropic_beta_claude_tag_slack_channels` data source. The schema lists no nested attributes for either of them. The same holds for the four options of `items.settings.reply_mode`, which are `always_awake`, `automatic`, `mention_only` and `thread`.

```text
items.sources.enabled.default
items.sources.enabled.slack_default
items.sources.environment_id.default
items.sources.environment_id.slack_default
```